A Claude Code credential can be revoked by pasting the credential itself, and in that case the kind reported for it in the Claude Compliance API feed may be inaccurate. The revocation still takes effect as normal, and the identifier logged for it is not affected by a wrong kind. Anyone reading these entries from `GET /v1/compliance/activities` should therefore treat `credential_type` as best-effort for pasted credentials and rely on `jti`, the credential's identifier, in the `claude_code_credential_revoked` activity.